For a gardening club's newsletter helper, a volunteer coder wants page reading switched on, web searching off, and a human check before any file is overwritten. Per-tool choices like these go in the `configs` array of the Claude Managed Agents toolset `agent_toolset_20260401`. An entry looks like `{ "name": "...", "type": "...", "enabled": bool, "permission_policy": {...} }`, and `name` picks the built-in tool: `bash`, `read`, `write`, `edit`, `glob`, `grep`, `web_fetch` or `web_search`.

```json
"configs": [
  { "name": "write", "permission_policy": { "type": "always_ask" } },
  { "name": "web_fetch", "enabled": true },
  { "name": "web_search", "enabled": false }
]
```

The `always_ask` policy pauses the session until the application confirms the call. Entries for `web_search` and `web_fetch` additionally accept web settings; the web tools can be restricted with `allowed_domains` or `blocked_domains`, which helps when the sites are known in advance.